Sensitive remote targets is the `autoMode.environment` entry for the namespaces, hosts, or containers that count as production in Claude Code's auto mode. Its default is a name check: the classifier counts a host or namespace as a sensitive remote target when `prod` or `production` appears as a whole word in its name. Under that default, `prod-db` counts and `webprod01` doesn't.